**Default dialect versus full feature support in MCP**

Two questions about JSON Schema 2020-12 in the Model Context Protocol (MCP) were handled by two different proposals. The first question is which dialect applies to an embedded schema that has no `$schema` field. SEP-1613, created 2025-10-06, answered it with 2020-12 and called that answer a foundation. The second concerns comprehensive support for the features of 2020-12. Someone looking for that broader work should look to SEP-834, Full JSON Schema 2020-12 Support.